**Q: Do I need a paid regulatory feed or CourtListener before the regulatory-legal plugin will monitor anything?**

No. In the regulatory-legal plugin from Anthropic's claude-for-legal repository, free feeds are the baseline, so every team gets monitoring regardless of subscriptions. Feed setup happens in Part 4 of `/regulatory-legal:cold-start-interview` and takes 2-3 minutes. Claude asks whether you have a paid regulatory feed subscription, including which provider and which alerts are configured, and whether you use CourtListener and with which trackers. The skill marks these as "additive, not required." If you have them, they are configured as an enrichment layer on top of the free feeds. If you don't, the free feeds are sufficient to proceed.